An operations engineer at a meal-delivery service holds an `org:admin` OAuth token bound to a workspace called "kitchen-tools". It manages other workspaces in the Anthropic organization without complaint, but every call to `/v1/organizations/webhooks` fails.

Both observations match how the Admin API behaves. On its endpoints, an `org:admin` token isn't confined to the workspace it is bound to, which explains the wide reach. The organization webhooks endpoints are an exception: a token bound to a workspace other than the Default Workspace cannot use them.

Three credentials do work there:

- an Admin API key (`sk-ant-admin...`), created in the Claude Console by an organization admin
- an `org:admin` token bound to the Default Workspace
- an `org:admin` token bound to no workspace

She can switch the webhook script to an Admin API key in `ANTHROPIC_API_KEY` and keep her current token for the other work.